`ANTHROPIC_ENVIRONMENT_KEY` holds the environment service key for a self-hosted Claude Managed Agents environment (beta). The key authorizes a worker to poll the environment's work queue and to submit results back to sessions. It belongs in a secrets manager and should not appear in environment files or sandbox images. If you suspect that it has been exposed, rotate it immediately. A worker that uses Managed Agents through a cloud platform authenticates with that platform's credentials instead.